Oskar, an indie app developer, switched Claude Code to an API key. The instruction packs from a server he added himself still work, but those from his claude.ai integrations have vanished.

This is expected for MCP skills, the skills that Model Context Protocol servers provide. They are on with an API key, with a Console login, and with a long-lived token from a Pro, Max, Ultra, Team, or Enterprise plan. For these three sign-ins, claude.ai connectors don't load, so only skills from other MCP servers can be used. That explains which of Oskar's skills survived.

Had all of them disappeared, he would look at his organization's settings. With an API key, Console login, or long-lived token, MCP skills are off if the organization uses zero data retention or customer-managed encryption keys, or has product feedback turned off.